**Walking through every page of a Bundle's host list**

Mei-Lin builds an internal dashboard that shows all hosts a Claude Tag Bundle allows or blocks. Her first version counts upward with `page=1`, `page=2`, as she does with other services, and she is unsure when the loop should stop.

List Bundle Domains, the beta Claude API endpoint behind her dashboard, paginates with a cursor instead of page numbers. Each response includes `next_page`, an opaque string that she should copy unchanged, without parsing or constructing it. The optional `page` query parameter takes that string.

Her loop becomes:

1. Call `GET /v1/organizations/claude_tag/bundles/{bundle_id}/domains` with no `page` parameter.
2. Store the entries in `data`.
3. If `next_page` is a string, repeat the call with `page` set to that value.
4. If `next_page` is null, stop, because that was the last page.